**Tool runner exit conditions**

The tool runner, the beta SDK helper that automates tool use on the Claude API, can finish its loop in three ways. The ordinary ending comes when Claude returns a message that contains no tool use. A second ending applies only if you set `max_iterations`, in which case the runner stops on reaching that number. The third is in your hands: a `break` statement in the loop body ends the loop at whichever iteration you choose. With no cap and no `break`, only a message free of tool use stops it.